`httpx_mock` in a test file signals `pytest_httpx`, one of the HTTP mocking tools to review when a project adopts `anthropic` Python SDK 1.x. The others are `respx`, `vcr` and `MockTransport`. Version 1.x moved its HTTP layer from `httpx` to the fork `httpx2`, so mocking that patches `httpx` stops seeing SDK traffic. The failure is silent, which is why the strings are searched for directly.

```bash
rg -n -F "httpx_mock" tests/
rg -n -F "respx" tests/
```